**I expected `clear_tool_uses_20250919` to remove my finished test-run results. They're all still in context. Bug?**

That's intended. Context editing is supported with async tools on the Claude Messages API, but `clear_tool_uses_20250919` skips async calls, meaning calls you answered with `status: "running"` and completed later. The call and all its results remain even after it has ended.

There's a cache side effect to plan for. Those retained results can hold the prompt above an `input_tokens` trigger, which is the default trigger. Once that happens, each new ordinary tool result can make the edit clear an older one, and the prompt cache is invalidated every time. Set `clear_at_least` so that clearing happens in larger batches.